**Literal `${VAR}` text in a loaded MCP server**

A Model Context Protocol (MCP) server can load in Claude Code with a raw `${VAR}` string still in its configuration. That happens when the referenced variable is unset and no default was supplied; the server isn't blocked, but `/mcp` and `claude mcp list` show a warning naming the variable. Be aware that certain credential variables in a remote server's `url` or `headers` behave differently, silently reading as empty. To clear the warning, define the variable or write the reference with a fallback value as `${VAR:-default}`.